**The Admin API says my bucket is `available`, but the Console has no such label. And what on earth is `draining`?**

The API and the Claude Console name some states differently. In Enterprise Frontier Safeguards (EFS, in beta), an External Storage is Anthropic's record of your customer-owned bucket, and its `status.type` maps to a label under **Storage destinations**:

| API status | Console status | Meaning |
| --- | --- | --- |
| `pending_configuration` | Needs setup | Registered but not yet activated |
| `available` | Ready | Activated, with no workspace using it |
| `active` | Active | At least one workspace is set to use it |
| `draining` | Draining | Unused now, but at least one workspace used it before |

Your `available` bucket shows as Ready. While a bucket is `draining`, keep both the bucket and Anthropic's access to it.